**Q: First migration for me! Our calls pass through a company gateway with an SDK nobody has touched in ages. What do I verify when I change the model name to Claude Sonnet 5.6?**

Along with updating the model ID to `claude-sonnet-5-6`, confirm support at each layer: your platform, deployment, region, SDK, and any gateway. In your setup, the gateway and the old SDK both need a look.

Next, find any Messages API code that has been running without thinking. Thinking can't be disabled on Claude Sonnet 5.6, so move that code to adaptive thinking with `output_config.effort` set to `low`, and raise its output limit (`max_tokens`). Both steps apply no matter which model you're migrating from.